**Timeline of the support-desk "Single loop plan"**

The plan at `examples/support-desk/example-run/plan/PLAN.md` in anthropics/single-agent-loop-kit records an audit, dated 2026-10-08, of a made-up retailer's support system.

**By the end of step 0.** Each agent has one verdict, chosen from main, merge, fold, as-tool and keep. Beside it stand a one-sentence reason, evidence from code lines or traces, and a confidence level. A status box is ticked to show that the person agreed to the verdicts.

**Recorded ahead of the fold step.** A part called "Prompt notes" collects what that step will need from each prompt. It covers four kinds of material: hard limits that belong in tools, persona to drop, instructions about other agents, and router rules that conflict.

**During step 1.** The evals are filled in. On 2026-10-08 the person agrees to golden task completion as the main metric, based on `evals/golden.jsonl` and `evals/run_eval.py`. Its 12 end-to-end tasks are graded on backend actions and the reply text, with the route left out, and tags supply per-agent slices.

**By the end of step 1.** The baseline has been measured on `KIT_MODEL=claude-opus-5`, 12 tasks x 2 reps. It covers tasks complete, latency, tokens and model calls per task, plus the movement in score between reps. The second status box is ticked:

```
- [x] Verdicts agreed with the person (end of step 0)
- [x] Main eval agreed and baseline measured (end of step 1)
```

**After the run.** The measured results and the result lines are removed from the plan. The example-run README keeps the command that prints them from the recorded logs.

**In any later session.** Work picks up at the first unticked status box, then at the first unticked item in the worklist.